Kwame administers systems from a Linux workstation and has settled on Fable 5.2 for his Claude Code work. He keeps scrolling through shell history to find the long launch command that names the model, and he wants plain `claude` to do the job.

The `ANTHROPIC_MODEL` environment variable sets the default model for future terminal sessions of Claude Code. On Linux the default shell is bash, which `echo $SHELL` confirms by printing `/bin/bash`, and its config file is `~/.bashrc`. Kwame appends an export line containing the Fable 5.2 model ID and then applies it:

```bash
echo 'export ANTHROPIC_MODEL="claude-fable-5-2"' >> ~/.bashrc
source ~/.bashrc
```

He then closes the terminal completely, opens it again and starts Claude Code with `claude`. From then on, Fable 5.2 is his default in the terminal.